A conclusion reached during a run that a question is simply open, or that the goal lies beyond the state of the art, must not be carried into later rounds as though the matter were closed. The planning judge is instructed to reopen it and direct attempt queries, which are questions to workers that try to settle a flagged open point, straight at it. The wording singled out is "established: open", and the instruction appears in the plan brief of `/math-proof:siege`, in the math-proof plugin of Anthropic's claude-plugins-official repository.